**Capacity planning for an in-memory index: how many bytes per value do Voyage AI embeddings take out of the box, and what are the cheaper options worth?**

Plan on 4 bytes per value. With `output_dtype` unset, Voyage AI returns the `float` type, a list of 32-bit single-precision floating-point numbers, which provides the highest precision and retrieval accuracy.

Quantization converts those values to a lower-precision format, and you request it through `output_dtype`. Compared with `float`, 8-bit integers (`int8` or `uint8`) reduce storage, memory and costs by 4x, and 1-bit binary values (`binary` or `ubinary`) reduce them by 32x. Only supported models enable quantization, so check the Create text embeddings reference for the Atlas Embedding and Reranking API to see which data types your model offers before you size the index around one.